**Q: I'm new to this. Which Botify data can Claude query through the Botify plugin, and in what query language?**

The relevant piece is the `botify-tables-sql` skill in the Botify plugin for Claude. It queries Botify's data warehouse, which covers crawl, logs, Search Console and AI visibility data. Queries are written in BigQuery Standard SQL and go through the `tables_*` tools of Botify MCP, the connection that Botify says links AI assistants directly to its platform. Beyond fetching data, the skill is described as putting the query results to use for SEO and for GEO, with the latter standing for Generative Engine Optimization.